**Watching the key get used**

Curiosity drives a developer of a chess-coaching app to ask for proof that his own key is really being called when Claude stores data. He starts sketching a proxy to sit in front of his key service and count requests.

No proxy is needed. With customer-managed encryption keys (CMEK), Anthropic asks the customer's key management service (KMS) to wrap and unwrap data keys, and the cloud's audit log can record every operation Anthropic performs with the key.

Two details help when reading that log. Logging may have to be turned on first; where that is so, Anthropic's setup page for the KMS lists it as a prerequisite. And in AWS CloudTrail, some entries are expected errors, so an error entry there doesn't always signal a problem.